**Collection path versus item path in the Claude API's beta organization Webhooks API**

The beta organization Webhooks API of the Claude API reuses two paths for five of its operations. Which operation runs depends on two things: the HTTP method, and whether the path ends in an endpoint's ID. The collection path, `/v1/organizations/webhooks`, refers to the organization's webhook endpoints as a set. The item path, `/v1/organizations/webhooks/{webhook_endpoint_id}`, refers to a single one.

| Method | Collection path | Item path |
|---|---|---|
| `GET` | Lists the organization's webhook endpoints | Retrieves one endpoint by ID |
| `POST` | Creates an endpoint | Updates the endpoint |
| `DELETE` | Not one of the operations | Deletes the endpoint |

Reading the `GET` row shows the difference in scope. `GET /v1/organizations/webhooks` returns the list of endpoints, while `GET /v1/organizations/webhooks/{webhook_endpoint_id}` fetches only the organization webhook endpoint with that ID.

The `POST` row holds two quite different actions. Sent to `/v1/organizations/webhooks`, a `POST` makes a new organization webhook endpoint. Sent to `/v1/organizations/webhooks/{webhook_endpoint_id}`, it modifies an existing one. That update is partial: only the fields included in the request are changed, and any field left out keeps its value.

`DELETE` appears once. A request to `DELETE /v1/organizations/webhooks/{webhook_endpoint_id}` removes the organization webhook endpoint that the ID names.